# Worked example: sorting three records by mismatch class

Step 8 of `daily-production-report`, a skill in Anthropic's Claude for Manufacturing plugin, builds the exceptions list for the morning production report. Each candidate is classified first, using the numbered mismatch classes of the `data-consolidate` skill. The class is decided from the record's own type and dates, never by recognising a part number, and routing happens before any row is numbered:

- Classes 1, 2, 3, 4, 5 and 8 are exceptions or problems.
- Class 7, a date-window gap, is a coverage statement in the freshness banner.
- Class 6 goes under "Checked, nothing wrong", unless it carries `contradicted_by`.

**Record one: a part in the item master with no plan and no production.** This is a genuine one-sided record, class 6, whose rule is "report, do not alarm." It leaves the exceptions list and every count of problems, and gets one line in the "Checked, nothing wrong" block: *"in the item master, not planned and not produced this month."* A machine with no downtime, or a supplier with no purchase orders in the window, is handled the same way. The skill's reasoning is that a single false alarm makes a supervisor stop reading the remainder of the list.

**Record two: WO-88412, closed with no output.** It is also one-sided, but NCR-2026-0141 found bad parts from it. Because another source contradicts it, it becomes an exception, labelled *"one-sided, contradicted by NCR-2026-0141"*, and never sits under "nothing wrong".

**Record three: WO-88201, a duplicate key (class 8).** The count is of rows that collide at the tab's grain, taken from the query. The work order has three rows. The 509 and the 480, both at 07:00, collide, while the 95 on the 23:00 shift is its own shift. The report states both numbers: three rows, two colliding.